**Comparison: ending Claude output by token limit or by stop sequence**

Two request parameters in the Claude Messages API can end a response early, and they leave your code in different positions. The comparison uses the Python SDK and `claude-opus-5-6`.

| | `max_tokens` | `stop_sequences` |
| --- | --- | --- |
| What you set | A token limit | A list of custom strings |
| Example | `max_tokens=10` | `stop_sequences=["END", "STOP"]` |
| Resulting `stop_reason` | `"max_tokens"` | `"stop_sequence"` |
| Next step | Raise the limit or continue in another request | Read `response.stop_sequence` |

A limit cuts wherever it falls. Ask `claude-opus-5-6` to "Explain quantum physics" with `max_tokens=10` and the reply is truncated, so treat it as partial and consider a further request to continue it.

A stop sequence is a marker that you chose, and the response reports which one fired. Both parameters can appear in one call:

```python
response = client.messages.create(
    model="claude-opus-5-6",
    max_tokens=1024,
    stop_sequences=["END", "STOP"],
    messages=messages,
)
if response.stop_reason == "stop_sequence":
    print(response.stop_sequence)
elif response.stop_reason == "max_tokens":
    print("Truncated")
```

Tools make the `max_tokens` branch more demanding, because the cut can land inside a tool call. For requests without strict tools, inspect `response.content[-1]`. If its `type` is `"tool_use"`, repeat `client.messages.create` with identical `messages` and `tools` and a bigger limit such as `max_tokens=4096` to get the full call. With strict tools, looking at the last block is not enough, since the cut-off call can be absent from the response. Retry with a higher limit after any `max_tokens` stop in that case.

Requests that enable Resumable Messages (beta) handle `max_tokens` by that feature's steps instead.